Suppose a host's manifest for an MCP-served skill includes `skill://pdf-processing/templates/invoice.md`, yet a directory read of `skill://pdf-processing/templates` no longer shows it. The server has stopped serving that file, so reading it fails. The manifest belongs to the skill's entry, which is a point-in-time snapshot and is now stale. In the Model Context Protocol Skills Extension (SEP-2640, Final, created 2026-04-23), the fix for this gap between the manifest and `resources/directory/read` is refreshing the entry through `skills/get`.